The decision tree in the Rivet SDK runbook, which belongs to the Zoom plugin in `anthropics/knowledge-work-plugins`, has a branch for a failing OAuth install in a `@zoom/rivet` app. It names two causes: a redirect URI or state store mismatch, and an unsupported receiver mode. The same runbook lists `redirectUri` and `stateStore` as the settings that User OAuth modules require.